Owen is a freelance bookkeeper whose client, a small landscaping company, has no accounting system he can plug into Claude. He has a spreadsheet of last month's figures and wonders whether he can still get an income statement.

He can. When no data source is connected, the financial-statements skill in Anthropic's finance plugin, from the knowledge-work-plugins repository, tells Claude to suggest connecting an ERP or data warehouse, and to offer alternatives: pasting trial balance data, uploading a spreadsheet, or providing income statement data for analysis.

Claude then asks for three inputs. It needs current-period revenue and expense data, by account or category; comparison period data, meaning prior period, prior year and/or budget; and any known adjustments or reclassifications. Owen uploads his spreadsheet, adds the comparison figures, and lists the entries he reclassified. A qualified financial professional should review the resulting statement before it is used in reporting or filings.